An IT administrator gets a request from the research team to install a plugin that connects their AI assistant to Rally. Since it appears in the Claude marketplace, he assumes Anthropic has checked that each tool works and will stay the same.

The listing for the Rally MCP plugin (rally-mcp) says otherwise. Its warning reads: "Only use plugins from developers you trust. Anthropic does not control which tools developers make available and cannot verify that they will work as intended or that they won't change."

So his decision rests on whether he trusts the developer. The tools listed, such as `build_study` and `cancel_interview`, are made available by the developer, and Anthropic cannot verify that they will behave as intended or remain as they are.